**Q: Want Claude to run code. Don't want to maintain a sandbox. Options?**

Use the code execution tool on the Claude API. It exists for exactly the case where Claude needs to run code in a sandbox that you would rather not manage. The sandbox is a container hosted by Anthropic, and it comes with built-in file and bash sub-tools.

Code execution is a server-side tool, meaning that it runs entirely on Anthropic infrastructure once you declare it in `tools`. No client-side execution is involved, so your application never runs the code. This differs from the standalone Anthropic-provided bash tool, which is client-side and relies on your own harness to execute each command Claude emits.